Large pull requests that mix several things tend to be returned to their authors for splitting in the repository of Anthropic's official C# SDK. To avoid that, a contributor limits each PR to a single logical change, bases it on the current default branch, and isolates edits that only touch formatting, line-ending fixes among them, in a separate commit. These expectations appear in the `CLAUDE.md` contributor guide of `anthropic-sdk-csharp`.